Version control output is one measure of Claude Code adoption, and the Claude Code Analytics API reports two numbers for it in each daily record. Both are tied to Claude Code's own features: git commits made with its commit functionality, and pull requests made with its PR functionality. To chart them from this Admin API, read `core_metrics.commits_by_claude_code` for commits and `core_metrics.pull_requests_by_claude_code` for pull requests, adding up an actor's records for daily totals.